**Estimating the work: what grows with each new ZDR customer**

A vendor on Claude Platform expects twelve end customers (its own customers) to apply to Anthropic for zero data retention (ZDR) on Covered Models. The six-step process divides into a fixed part and a part that repeats.

*Done once, however many customers apply:* separating traffic into a ZDR workspace and a 30-day-retention workspace (step 1), and accepting the Platform Zero Data Retention terms (step 2), followed by a check that access is on.

*Done twelve times:* steps 3–6.

- **Step 3.** Create a user profile with `access_type` set to `application`, the default. Java and PHP call the field `accessType`, C# and Go call it `AccessType`, and the CLI flag is `--access-type`. Attribute each of the customer's requests with that profile's ID.
- **Step 4.** Make two contacts. The first delivers Anthropic's "Apply from a vendor's link" guide, which lets the customer gather what the application asks for. The second, once the customer is ready, delivers an enrollment link created for its profile.
- **Steps 5 and 6.** Check for approval, then move the traffic. Nothing moves before step 6.

The count of twelve may shrink, because links go only to customers who need ZDR, meet the application's conditions and are likely to qualify.

Some work falls outside this estimate. If two of the twelve also want Enterprise Frontier Safeguards, their ZDR still follows these steps, while Enterprise Frontier Safeguards has a separate onboarding process for customers who apply to Anthropic. Cloud-platform vendors, and vendors whose end users can't direct or prompt the model, take different routes.